A missing `id` and `version` on a workflow run thread's agent is expected in Claude Managed Agents (beta) when the workflow, the program the session's agent wrote, defined that agent itself. Such an agent is called inline and is marked with `type` `inline`. When the ID and version are present, the thread runs an agent you listed in the `predefined_agents` list of `workflows` in `multiagent`. A listed subagent's thread shows both values too. All of this is read from the thread's `agent` field.